A team deciding where its Claude Managed Agents definitions should live has two options: files under version control, or create calls written with an SDK such as the Anthropic Go SDK. Files are the recommended choice for agents and environments alike. In-code creation is reserved for situations that require programmatic provisioning, and in production it then goes in setup, away from the request path. The Anthropic CLI command that syncs the version-controlled files is `ant apply`.